**We want Claude data encrypted under our own AWS key. What does that setup involve at a high level?**

The feature is called customer-managed encryption keys (CMEK), and with AWS Key Management Service (KMS) it takes three stages. You create a key in AWS KMS, you grant Anthropic access to it through the key's policy, and then you put the key to use in Claude Platform or Claude Enterprise.

Look at your Claude Console sidebar before you begin. If it shows **Account managed by AWS**, this procedure isn't the one for your organization. Those organizations follow a separate CMEK setup written for Claude Platform on AWS.